Before letting his team connect a new video tool to the museum's archive of recorded curator talks, Tomasz wants to know what it can actually do to those files, and especially whether it can remove anything for good.

The VideoDB plugin's listing in the Claude marketplace spells out what the VideoDB server does. According to the listing, the server uploads media and creates shareable links for playback or download. It switches collections between public and private. It sends webhook alerts (automatic messages to another system) and feedback. It can also permanently delete media, collections and analysis data.

So the answer to Tomasz's main question is yes: the listing states that deletion by the VideoDB server is permanent and reaches media, whole collections and analysis data, and that the same server controls whether a collection is public.